The memo from the ip-legal clearance skill in Anthropic's claude-for-legal repository ends with a Citation verification notice. It says that every case, registration number, statute and database result in the memo must be verified against the authoritative source before anyone relies on it. The notice names registration numbers, class designations and first-use dates as the most common sites of error, and it closes with "Do not cite a result you cannot open."